**Q: When I report a bug to Claude Code, how might I describe triggering it and what went wrong? A concrete model would help.**

The content-rich debugging prompt example in Anthropic's guide "Scaling agentic coding across your organization" offers one. Its numbered reproduction steps run from launch to failure: start the application with `npm run dev`, navigate to `http://localhost:3000/dashboard`, enter the test credentials, click the "Sign In" button, and observe the 500 error in the browser network tab.

It then sets expected behavior against actual behavior. The expected result is that the user logs in, receives a JWT token and redirects to `/dashboard` with 200 status. The actual result is a 500 status with an "Authentication failed" message, and the user remains on the login page.